While writing an onboarding guide for new developers at an appliance maker, a technical writer lists the fixed sets of values in Zoom's Android support kit. An editor marks one name as a typo because it has two capital I's in a row. The writer needs to know whether to change it.

The spelling matches the Zoom plugin's Android reference map, kept in the GitHub repository anthropics/knowledge-work-plugins. The map lists five enums, meaning types with a named set of values, for the Zoom Contact Center Android SDK:

- `ZoomCCIInterfaceType`
- `ClientEvent`
- `IMStatus`
- `CCServerType`
- `VideoPreviewOption`

`ZoomCCIInterfaceType` appears there with a double I, unlike the core type `ZoomCCInterface`, which has one. The writer keeps the spelling and can confirm it against the map's primary reference, https://marketplacefront.zoom.us/sdk/contact/android/index.html. The guide should also repeat the map's advice to keep runtime guards for enum or value additions.